An invoice-processing agent requires Claude's output to fit a schema and uses strict tools. Occasionally a turn ends with `stop_reason: "schema_enforcement_failed"`, or, when streaming, with an `error` event. The developer's hand-written loop appends whatever came back to its history list and relies on a later 404 to trigger recovery.

The agent uses message threads, the Claude Messages API beta (header `message-threads-2026-08-12`) that keeps the conversation on the server. When output never matches its schema, the API might not store that response, though the SDK's thread helper can keep it.

A custom loop should act right away instead of waiting for the 404. It leaves the failed response out of its history, then sends the remaining conversation, with `system` and `tools`, in a new request with `"thread": {"type": "create"}`.